Token counts on a declined Claude request do not prove that money was charged. Billed and unbilled refusals both report tokens, and nothing in the response labels which kind a given refusal is. A developer reconciling costs on Claude Platform has to work it out by asking two questions. First, did the model produce any output before declining? Second, which refusal category was returned? The token counts are in `usage`, and the category is in `stop_details.category`. This way of counting holds on every platform.